**Q: Slash command for Claude API latency work? And where do I type it?**

The command comes from the Claude API skill, and you run it inside Claude Code:

```
/claude-api latency-optimize
```

Type `/claude-api` followed by `latency-optimize`, with the hyphens exactly as shown. Latency is the time a Claude model takes to process a prompt and produce its output. The command measures the places where your application is waiting on the Claude API, and it tests changes meant to cut that waiting while keeping output quality from dropping. The Claude API skill is described at https://platform.claude.com/docs/en/agents-and-tools/agent-skills/claude-api-skill.